Claude Meetings is a beta feature, announced by Anthropic on November 12, 2026, that starts working when someone adds Claude to a Google Meet call. According to Anthropic, Claude then does three things alongside the team while the meeting is happening: it writes notes, it answers questions, and it builds docs live. The feature is rolling out on Claude Team and Enterprise plans.